`max_characters` comes with a duty for the code that handles Claude's text editor tool. When a `view` command is run and the tool configuration specifies this parameter, the developer's code reads the file, truncates its contents to that length and only then returns them to Claude in a `tool_result` content block. With `"max_characters": 10000`, for example, the handler cuts the contents at 10,000 characters. The parameter is optional and is compatible only with `text_editor_20250728` and later tool versions.